A hotel group's developer has trial-graded several guest-review replies written by Claude and pasted the scores into a chat thread. The manager who has to approve the grading sees numbers but none of the replies behind them.

The build-eval workflow, started with `/claude-api build-eval`, reviews these pilot cases in a report instead of a chat summary. The cases are written as `results.jsonl` rows plus one trace file each, where `<flow>` names the app flow being tested and `<id>` names the case:

```
.claude/hillclimb/<flow>/baseline/results.jsonl
.claude/hillclimb/<flow>/baseline/traces/<id>_rep0.json
```

The report builder is then run on the flow directory, `.claude/hillclimb/<flow>/`, and produces `report.html`. The manager opens that file, reads the graded cases and says whether any of them deserved a different score.